**Hook display in the Claude Code transcript (version 2.1.326)**

Hook failures, blocks and timeouts got a clearer presentation in the Claude Code transcript with version 2.1.326, released November 16, 2026. Failures switched from grey to red. A hook that stopped Claude was displayed in yellow. The release also began printing the reason underneath these entries.